A custom prompt evaluation workflow for Claude is a process for checking how well a prompt does its job. The Claude Academy course "Claude with Google Cloud's Vertex AI" begins this workflow with two steps. First, you write a solid initial prompt for the goal you have in mind. Second, you generate test data, meaning a set of inputs to run through that prompt so its performance can be seen. The course's example pairs a prompt for writing AWS-specific code with a dataset of AWS coding tasks.